**"Come back to me first" is not a guarantee in Claude Tag**

Telling Claude in Slack to check with you before it acts influences what Claude does, yet Claude remains able to make the decision itself. For choices where you merely prefer to be asked, the instruction is how you say so. For a choice that a person absolutely has to make, words in the thread aren't enough. A merge that needs human sign-off, for example, should be guarded by branch protection. Claude Tag users pair the instruction with that kind of enforced control.